**Q: How do we sign up for Claude for Government?**

Submit a request through Anthropic's Contact Sales form, and when the form asks for your industry, choose "Government & Public Sector." That is the route Anthropic gives for government organizations that want to start using Claude for Government, its FedRAMP High authorized product. The product is available to U.S. federal, state, and local government agencies and to qualifying public sector organizations. For more information before or after sending the request, Anthropic points to the Claude for Government administrator guide, and organizations can also contact its Sales team to learn more or get started.